**Deciding where to message Claude Tag**

Start from whose work it is and whose credential should touch the data. For a task the team shares, where a common service-account credential set up by an admin fits, tag Claude in a Slack channel. For something personal, or when you prefer that the data be reached under your own authenticated identity, use the path on which Claude Tag runs with your claude.ai account: a one-to-one DM.